Samir's C# helpdesk bot for a bicycle retailer sends the same long repair manual with each question, and questions trickle in across the afternoon. He wants that repeated material to stay cached longer, and he would like to experiment with sending the whole catalogue at once. Version 0.1.0 of the Anthropic C# SDK (2025-10-27) addressed both. It made 1-hour TTL Cache Control generally available. TTL stands for time to live, the period a cached entry lasts, and Cache Control governs prompt caching. The release also added the `context-1m-2025-08-07` beta, whose name refers to a 1M context. The two differ in status: Samir can treat the 1-hour option as generally available, while `context-1m-2025-08-07` was added as a beta. Version 12.0.0 (2025-12-10) listed both again.